Clinical Trial Forecast, Anthropic's skill for estimating a registered trial's probability of success, does not return an identical figure each time. Two runs on the same files give different numbers. For a decision that matters, its README therefore advises running the skill more than once and comparing the results. Each run ends with a closing message, which lists the papers the run wanted and could not find.